Technical writer Josefina is naming the pieces of her first Claude Code add-on. Her draft list includes `Style check!`, `docs.lint`, and a row identifier built from a long file path with slashes.

The add-on is a mod, a plugin with event hooks, and one naming rule covers several of its identifiers. Command, tool, subagent type, and pane names, the `id` of a placed row, and the `scene` of a backdrop may use only letters, digits, `_`, and `-`, up to 64 characters.

All three drafts break the rule, because spaces, exclamation marks, dots, and slashes are outside the allowed set. Josefina can rename the first two `style-check` and `docs_lint`. For the row `id`, she should replace disallowed characters with `-` or `_` and keep the result within 64 characters.